**Q: Our OAuth server only accepts traffic from allowlisted IPs. Are we forced to allowlist Anthropic's egress ranges before Claude can use our MCP server?**

You can avoid that with a split-endpoint configuration in MCP Tunnels (private beta). Claude's backend has to reach your auth server for three things: OAuth discovery, client registration and token exchange. Those backend-to-backend calls can be routed through the tunnel. The browser-facing `/authorize` endpoint stays on your existing allowlisted hostname.

The split works because Claude never needs to reach the authorize URL itself. It reads `authorization_endpoint` from your discovery metadata and redirects the user's browser to that address.